**`prefix_binding_mismatch` entries as a migration test for Claude Fable 5.2**

A `prefix_binding_mismatch` entry in `input_transformations` points to a Claude Fable 5.2 thinking block whose preceding `system` prompt, `tools` or messages changed. Code that builds the Messages API `messages` array itself should look for these entries before migrating. Run a session against `claude-fable-5-2` with this beta header and setting:

```text
beta header: thinking-binding-controls-2026-08-01
prefix_mismatch_behavior: "drop_block"
```

Log `input_transformations` during the session, then fix the history edit behind every such entry.